For single sign-on through OneLogin, Claude has to receive the identity provider's details, and the WorkOS setup flow in the Claude organization's settings prompts for an upload to get them. To have the upload ready, open the Claude app in the OneLogin Admin portal, go to its SSO tab, and download the Issuer URL metadata. This applies on Claude Team and Enterprise plans and in Console organizations that have a parent organization.